**`AWS_BEARER_TOKEN_BEDROCK` and the `ant` CLI**

`AWS_BEARER_TOKEN_BEDROCK` changes how `ant`, the official Claude Platform CLI, authenticates once it is using Amazon Bedrock. When the variable is set, the CLI sends its value as a bearer token and does not sign requests. When it is absent, `ant` signs with whatever the AWS default credential chain finds, which includes `AWS_PROFILE`, keys in the environment and an IAM role. Unset the variable if you want AWS-signed requests.